**Q: I'm writing a Claude Code mod and want to show some text inside the prompt box without it getting sent to Claude. I'd also like right-to-left text to display properly. Is either possible?**

A: Both arrived in Claude Code 2.1.300. A mod's prompt decorations gained `virtualText`, which is text drawn in the prompt box that never enters the draft or the submitted prompt. The user sees it, but it does not become part of what they send.

For right-to-left text, a mod's `Text` gained a `dir` prop. On Windows and in VS Code's terminal, the rows of that `Text` read in the right-to-left direction and sit flush right. The changelog names only those two environments for this behavior.